After `pip install "anthropic[mcp]"` on Python 3.10 or later, one import statement brings in the functions that adapt Model Context Protocol (MCP) objects for the Claude API. There is a helper for tools, a helper for prompt messages, and two for resources: one yields a content block and the other yields a file object. The module path in the Anthropic SDK is `anthropic.lib.tools.mcp`.

```python
from anthropic.lib.tools.mcp import async_mcp_tool, mcp_message, mcp_resource_to_content, mcp_resource_to_file
```